**A crash inside the error handler**

A crop-advice service for farmers calls the Messages API of the Claude API. Its handler for HTTP 429 reads the `retry-after` header, converts it to a number and sleeps. After months without trouble, the handler itself throws an exception, because the header is not there. The developer's first idea is to fall back to a 30-second wait.

That patch would hide the real cause. Most 429 responses are retryable, but the one triggered by the usage tier's monthly spend cap is not: every retry fails until access resumes. This 429 comes with no `retry-after` header.

On the Messages API it can be identified directly. The field `error.details.error_code` holds `enforced_spend_limit_reached`. The handler should test that field before touching the header. On a match, it skips the retry loop and alerts the team; for ordinary rate limiting, it waits the seconds given in `retry-after`.